**Bare mode's tools and context flags**

Bare mode (`--bare`) in Claude Code gives Claude the Bash, file read, and file edit tools. Because it skips auto-discovery, additional context is supplied through flags:

- `--append-system-prompt` and `--append-system-prompt-file` add to the system prompt.
- `--settings <file-or-json>` loads settings.
- `--mcp-config <file-or-json>` loads MCP servers.
- `--agents <file-or-json>` loads custom agents.
- `--plugin-dir <path>` and `--plugin-url <url>` load a plugin.

Hooks supplied through `--settings` or a flag-loaded plugin still don't run in this mode.